`pitch-agent` is one component of the Pitch Agent plugin on the Claude marketplace, and the listing describes it as an "End-to-end investment banking pitch agent." It takes two inputs: a target company and a strategic situation, for example "exploring strategic alternatives". Given those, the listing says, it autonomously pulls comps (comparable companies) and precedents (precedent transactions) from market data.